# Timeline of a session on a cloud provider in Claude Code 2.1.285

Claude Code can reach models through providers such as Bedrock, Vertex AI, Mantle and Claude Platform on AWS. This walk through a session's stages shows where version 2.1.285 changed the behavior, and which providers each change names.

**At launch: model checks.** On Bedrock and Vertex, Claude Code checks models at start-up. Models that the account cannot use are now remembered for up to a day, so they are not checked again on every launch.

**At launch: permission mode.** `claude -p` and Python Agent SDK sessions start in auto mode when no permission mode is configured, provided they are on a third-party provider or have telemetry off. This matches interactive sessions, and passing `--permission-mode` overrides it. A user whose settings default to another mode can also see the one-time offer to make auto mode the default, which was extended to third-party providers and to setups with telemetry off.

**On each request: signing.** For Bedrock, Mantle and Claude Platform on AWS, a request to a base URL with a non-default port now carries that port in the SigV4-signed Host header.

**When access changes: model fallback.** An admin may remove access to the default model. Bedrock and Vertex AI sessions then move to an older model of the same tier that is still available, instead of failing. The titles and summaries of sessions fall back with it.